**More reps cancel out all the randomness in an eval, right? My runner builds an artifact once and scores it many times.**

Not all of it. Reps, the repeated runs of each eval prompt, tighten only the noise they re-sample. If the runner for your Claude-powered app builds a generated artifact once and reuses it across reps, every rep sees the same build. The variation from one build of that artifact to the next is never sampled, so its build variance stays untouched however many reps you add. For reps to tighten that part of the noise, they would have to re-run the build as well as the scoring.